**Q: My client waits for the session to go idle before running any custom tool. That's the right pattern for Managed Agents on Bedrock, isn't it?**

Not when the `agent.custom_tool_use` event, which is emitted when the agent calls a custom tool, includes `evaluated_permission`. In the beta Managed Agents API on Amazon Bedrock, you act on that value the moment the event arrives:

- On `allow`, run the tool and send `user.custom_tool_result`.
- On `ask`, send `user.tool_confirmation`.
- On `deny`, leave the tool unrun.

Waiting for `session.status_idle` can stall your client. The session remains `running` for as long as it has other work, so an idle event for this call may come much later or never come. Waiting for idle is correct only when `evaluated_permission` is absent. The server can also close the call before you answer, for example at an interrupt.